Rather than drafting a prompt by hand, a user can state the outcome they are after and have Claude write the prompt. Claude draws on prompt engineering techniques such as chain-of-thought reasoning, aiming for a prompt that Anthropic describes as effective, precise, and reliable. This is the automatic prompt generation feature of the Anthropic Console.